Ending an app's ongoing access doesn't require the developer's help: a person who linked the app with Sign in with Claude, currently a beta service, can remove it themselves. Once they do, the app's refresh token for them stops working at once, and the access token stops working within a few minutes. The ID token stays valid until it expires, 10 minutes after issue. The path on claude.ai is **Settings > Account**, then **External apps you signed in to with Claude**.